**Questions and answers: what `/claude-api latency-optimize` asks you, and when**

**Will it interview me before doing anything?**
No. The workflow reads the code that calls the Claude API, profiles where the time goes and presents findings first. Only then does it collect your restrictions, once, through a single `AskUserQuestion` call containing up to four multiple-choice questions.

**What do the questions cover?**
Whether cost per task may rise, how far quality may drop, which latency metric matters most, and which requests count (p50, p90 or p99). The first option of each question is labelled "(Default)". A question that your request already answers, or that the code settles beyond doubt, is left out. Nothing is asked if you want documentation only or have gone away.

**What if I leave a decision open?**
The workflow states its default and carries on; reading, fetching and profiling don't wait for you. Spending is the exception, because its default is always "nothing billed".

**Why does the spending request come last?**
The price depends on your answers about restrictions. The approval request therefore follows the answers and ends the turn. A budget that you named yourself counts as consent for the runs inside it and nothing beyond it.

**My workload is an overnight job that tags a product catalog. Does this apply?**
If nobody waits on the traffic, latency is the wrong goal, and the workflow says so. It points you to `/claude-api cost-optimize` and to Batch Processing.

**We've fixed our model and effort level. What remains for the prompt wording?**
The workflow explains where wording can shorten your wait, then offers `/claude-api hillclimb` with the goal "Cut latency". That subcommand tests wordings against your eval, so it requires one that runs.